**How to Proceed After a Low Score on Anthropic's AI Readiness Matrix**

An organization that totals 8-15 points on the eight-dimension readiness matrix in Anthropic's Enterprise AI Transformation Guide is classed as Building Readiness. The guide advises it to secure executive sponsorship and establish governance before launching 1-2 narrow pilots. The steps below follow that order and use the matrix's descriptions, scored 1 to 6, as markers of progress.

**Step 1: Secure executive sponsorship.** The executive commitment row shows the range. An organization where AI is viewed as an IT project scores 1-2, the level named "Building foundation." A CEO who is interested but has competing priorities earns 3-4, or "Growing capability." The 5-6 level, "Transformation ready," applies when the CEO champions AI with a multi-year commitment.

**Step 2: Establish governance.** The risk and compliance row describes how controls mature. Reactive, manual controls sit at 1-2. An established program with regular audits moves the score to 3-4, and proactive, automated controls mark 5-6.

**Step 3: Check how the work is funded.** Budget and resources is another of the eight scored dimensions. Funding granted project by project rates 1-2, an established annual AI budget rates 3-4, and a secured multi-year investment rates 5-6.

**Step 4: Launch one or two narrow pilots.** In the guide's sequence for this band, pilots come after sponsorship and governance are in place, and they stay limited in both number and scope.